**Ultrareview in Claude Code: `Could not find merge-base`. Quickest fix?**

The error means `/code-review ultra` or `claude ultrareview` found no commit shared by your branch and the base branch it compared against. There are two fixes, and the right one depends on the cause.

If the comparison used the wrong branch, name your real base explicitly:

```text
/code-review ultra <branch>
```

If your clone might be missing part of its history, fetch the rest and then rerun the review:

```bash
git fetch --unshallow origin
```

Skip the second fix on a clone you know is complete, because git rejects it there with `fatal: --unshallow on a complete repository does not make sense`.